"Do not reason, just answer" was added to the system prompt of a public library's opening-hours bot after stray angle-bracket markup appeared in a reply. The developer expected cleaner output, but the markup persists.

This bot calls Claude Opus 5 with thinking disabled, a mode in which the model can emit `<thinking>` tags or other internal XML tags into its visible response. A system prompt rule that instructs the model not to think or not to reason increases this tag leakage, so the added line works against its purpose and should be removed.

The primary mitigation is to turn thinking back on and hold down cost through lower effort. If thinking has to stay off, a general rule such as "Do not include internal or system XML tags in your response" is more effective than one that names thinking tags.